**A nightly job pushes each Claude Enterprise member's cap from our HR data. After a month of runs, will everyone have thirty stacked overrides?**

Each member will have just one for the period. `POST /v1/organizations/spend_limits` in the Spend Limits API is an upsert, meaning it creates the override when none exists and overwrites it in place when one does. The key is the `(scope, period)` pair, here the user plus `monthly`, the only supported period.

```python
import anthropic

client = anthropic.Anthropic()
scope = {"type": "user", "user_id": "user_01AbCdEfGh"}

client.beta.organization.spend_limits.set(scope=scope, amount="40000")
client.beta.organization.spend_limits.set(scope=scope, amount="55000")
```

After both Python SDK calls, that user has a single override of `"55000"`, or $550.00 for USD. The job needs `write:spend_limits`, and all eight endpoints share 60 requests per minute per organization.